**Q: If I set `limit=5` when listing a federation rule's workspaces, do I get five at a time? And what are the allowed values?**

You get everything at once regardless. The Claude API's List Federation Rule Workspaces endpoint (`GET /v1/organizations/federation_rules/{federation_rule_id}/workspaces`) defines two optional query parameters:

- `limit`, a number of results per page, with a default of 20, a minimum of 1 and a maximum of 100.
- `page`, a string holding an opaque cursor taken from an earlier response's `next_page`.

Both are accepted, and both have no effect on this endpoint. All workspace enablements are returned in a single response, and `next_page` is always `null`, so there is never a cursor to pass back in `page`.